Participants in Sofia's virtual book club app for Windows keep missing announcements and are surprised when their small groups end. She wants on-screen notices for such moments.

`IMeetingBOControllerEvent`, the breakout room listener interface in the Zoom Windows Meeting SDK, has four status callbacks that supply them. The breakout rooms guide in the partner-built Zoom plugin, in Anthropic's knowledge-work-plugins repository, shows these signatures:

```cpp
void onNewBroadcastMessageReceived(const zchar_t* strMsg, unsigned int nSenderID)
void onBOStopCountDown(unsigned int nSeconds)
void onHostInviteReturnToMainSession(const zchar_t* strName, IReturnToMainSessionHandler* pHandler)
void onBOStatusChanged(BO_STATUS eStatus)
```

The first delivers a broadcast message. The second gives the number of seconds until rooms close. The third fires when the host invites the user back to the main session, and the fourth reports a status change. The guide's example prints each event to the console, using `std::wcout` for the `zchar_t` strings. Sofia can put her notices in the same overrides.